**The `max_tokens` check in Claude SDKs**

`max_tokens` above 21,333 on a non-streaming request is refused by five Claude SDKs. Python raises `ValueError`, TypeScript raises `AnthropicError`, and Ruby raises `ArgumentError`. Go, where the field is spelled `MaxTokens`, and Rust each produce an error. The check belongs to those SDKs; the Claude API has no such rule. The C#, Java and PHP SDKs and the CLI never refuse for the models on the Claude models list, and there the request runs until its timeout. A value like this triggers the refusal without streaming:

```json
{
  "max_tokens": 32000
}
```